The conversation-analysis prompt inside the hookify plugin's `/hookify` command asks an agent to return unwanted behaviors as a structured list with five fields per finding:

```
- category: Type of issue
- tool: Which tool was involved
- pattern: Regex or literal pattern to match
- context: What happened
- severity: high/medium/low
```

It tells the agent to focus on the most recent issues, in the last 20-30 messages, and not to go back further unless explicitly asked.